**Q: Suppose a cleanup turns up something I should look at later, but it doesn't map to any deal field. Does `crm-autopilot` have a place to put that in HubSpot, or would it make up some "follow-up" activity type?**

It uses a note. On its cleanup path, the `crm-autopilot` skill in Anthropic's Small Business plugin writes a HubSpot Note, the activity type `NOTE`, and sets `hs_note_body` when it flags something for future review that doesn't fit a field update. Making up a new type is ruled out: the skill is told to use HubSpot's standard engagement vocabulary and not to invent custom activity types.